Yuki, an Owner on the Enterprise plan, has saved a custom role with the **Claude Tag Admin** permission so that her colleague Omar can administer Claude Tag, Claude in Slack, without being an Owner. Now she can't work out how to connect the role to Omar.

A custom role applies to the members of the groups it is assigned to, so the link runs through a group. She has two routes:

* **New group:** go to **Organization settings > Groups**, select **Add group**, name it, pick the role under **Roles**, add Omar under **Members**, and select **Add group**.
* **Existing group:** open the role on the **Roles** page and add a group Omar already belongs to on the role's **Details** tab.

Either way, custom roles apply only to members whose role type is **Custom**, so Omar's role must also be changed to **Custom**.